Macaly Cloud, a plugin for Claude, can be used for two broad kinds of project, according to its marketplace listing. The first kind is websites: business websites, landing pages, portfolios and blogs. The second kind is custom applications, for which the listing names CRMs (customer relationship management systems), customer portals, dashboards, booking systems and internal tools as examples.